**I've always figured long chats with Claude drift, so I try to cram every requirement into message one. Is that necessary for building an interactive tool?**

It isn't. Across an extended conversation, Claude keeps hold of your design decisions and technical context. By the tenth iteration it still remembers the aesthetic requirements you began with, the technical constraints you set, and each refinement made along the way. That means you can plan a sustained building session and develop the tool step by step instead of specifying everything at the outset. One thing does belong in the opening prompt: technical quirks you already know about, since mentioning them early spares Claude iterations of diagnosis.